**Do we have to choose between uniform summaries and checkable ones? Our legal team wants both from Claude.**

You can have both. Claude can produce structured summaries that follow a format you set in advance. A predetermined format lets legal professionals grasp the key points quickly and makes it easier to compare one document with another, which helps most with complex legal language or technical jargon. For verification, Claude can be prompted to include an accurate citation for every legal point that the summary references, so ask for citations in your prompt. Those citations make it easier for your team to review the summary and confirm its content. Wanting standardized summaries and needing precise citations are each key indicators that Claude suits a legal summarization project.